Picture a loop on the Claude Messages API that runs a tool, collects its output and builds the next request from only the tool call and the result. That request lacks something required. Claude's response also contained blocks from its reasoning, and they must accompany the tool results. The loop should pass them along untouched and should not filter out the ones that show no text, because blocks without visible content are returned too. These required pieces are the thinking blocks, identified by `"type": "thinking"`.